# Review notes: a PAC file for Claude Desktop on 3P

A colleague submitted a proxy auto-config (PAC) file for `egressProxyPacUrl`, the Claude Desktop on 3P key (since version 1.44121.1) that points to a PAC file deciding the proxy per request. The file's answers are summarized here:

```text
inference endpoint    SOCKS only
github.com            DIRECT
api.github.com        DIRECT
all other hosts       PROXY proxy.example.com:8080, followed by DIRECT
```

**Inference endpoint.** Return an HTTP `PROXY host:port` here. An answer of only `SOCKS` means no proxy, and so does `DIRECT`.

**Trailing `DIRECT`.** When `DIRECT` follows a proxy that is down, new Code sessions skip the proxy fully until it is back. Keep that pattern only if this is the intended outcome.

**GitHub rules.** Code sessions can skip the proxy per `DIRECT` host for plugin marketplaces and for four GitHub hosts: `api.`, `codeload.`, `uploads.` and `gist.github.com`. The `api.github.com` rule is therefore usable on its own. The `github.com` rule is not: that host needs `DIRECT` for it and for all four of those hosts, and other subdomains come under the same rule. Three of the four are missing.

**Precedence.** The profile also sets `egressProxyUrl`, the fixed proxy key. The PAC URL wins when both are present, and if the PAC file can't be fetched, the app connects directly.

**Out of the file's reach.** Anything that skips `egressProxyUrl` skips the PAC file too: the workspace VM on Linux, EDR (endpoint detection and response) sensors, credential and header helper scripts, update downloads, the OS identity broker and the system browser.